**Same tunnel support, different header listing**

Support for private Model Context Protocol (MCP) servers is equal across the two Claude APIs that work with MCP tunnels: research preview, all models. The header listing is where they differ. A required beta value, chosen from `mcp-client-2025-11-20`, `mcp-client-2026-09-15` and `mcp-client-2026-11-21`, is tied to just one of them, and Claude Managed Agents is not that one. The API named for the `mcp-client-*` headers is the Messages API, where tunneled servers are called through the MCP connector.